Suppose an admin changes a security setting from one linked organization's settings page. In the Compliance API Activity Feed, that organization has the original entry, and the other linked organizations covered by the setting each receive a copy. Copying is limited to a fixed list: specific sign-in, sign-out, and failed sign-in types, plus four setting types. Those four are `org_compliance_api_settings_updated`, `org_connector_domain_guard_updated`, `org_domain_sso_enforcement_updated`, and `org_sso_toggled`.